When a Zoom Phone data pipeline stops working right after an endpoint or event upgrade, the thing to check is whether v2/v3 field mapping is missing. This link between symptom and cause is one of four entries in the fast decision tree of the Zoom Phone 5-Minute Preflight Runbook, a checklist that the partner-built Zoom plugin for Claude provides in its phone skill for use before deep debugging.